**Type hints and storage for a Claude keep-tail compaction loop in Python: what should `history` hold, and which settings do the two kinds of call share?**

Anthropic's example for keep-tail compaction (beta), which summarizes older turns and keeps recent ones verbatim, types the list with `BetaMessageParam` and appends each reply's full content:

```python
from anthropic.types.beta import BetaMessageParam

history: list[BetaMessageParam] = []
# after each response:
history.append({"role": "assistant", "content": response.content})
```

The reply is stored whole as `response.content`. Ordinary calls and the compaction call both go through `client.beta.messages.create` with `betas=["compact-2026-09-04"]`, the same `system` prompt and `model="claude-opus-5-6"`. The output limit differs between them in the example: ordinary calls set `max_tokens=8192`, and the compaction call sets `max_tokens=16000`.